Claude Tag sessions in a self-hosted environment run inside an organization's network, and their outbound traffic can be carried by a proxy running in that same network. For requests it checks, this component consults Anthropic on how to handle them, attaches credentials for the destination host, and sends them on from there. It is called the self-hosted Agent Proxy, distinct from Anthropic's own Agent Proxy for Anthropic-hosted environments. As a public beta feature, it has limits that an admin should review before setting one up.